`Anthropic::Mcp` is where the Anthropic Ruby SDK keeps its client-side MCP helpers, which convert Model Context Protocol (MCP) objects from a client you run yourself. `Anthropic::Mcp.tools(tools, mcp_client)` converts MCP tools to Claude API tools for the tool runner. `Anthropic::Mcp.message(message)` converts a prompt message to Claude API message format. `Anthropic::Mcp.resource_to_contents(resource)` handles resources as message content, and `Anthropic::Mcp.resource_to_files(resource)` handles them as files for upload. The helpers use the official `mcp` gem:

```bash
bundle add anthropic mcp
```